An agent that finishes the hard part of a job may want to spend fewer tokens on the remaining turns while its prompt cache stays valid. Claude Opus 5.6, Claude Fable 5.2 and Claude Mythos 5.2 allow that mid-conversation switch of effort level through a per-message `output_config`, provided the request runs on a supported platform. Claude Platform calls the feature per-message effort.